`default_installation_preference` is a read-only string on the Anthropic Terraform provider's `anthropic_beta_plugin_marketplace` data source. For an organization plugin marketplace it holds the organization-wide setting that every Plugin in the marketplace gets when the Plugin has no setting of its own. The named values are `required`, `auto_install`, `available` and `not_available`. For a member's personal plugin marketplace the attribute is null.

```hcl
data "anthropic_beta_plugin_marketplace" "example" {
  marketplace_id = "marketplace_..."
}

output "default_preference" {
  value = data.anthropic_beta_plugin_marketplace.example.default_installation_preference
}
```